**Q: The Claude Academy chatbot project has me writing an MCP client and an MCP server. So every real MCP project needs me to write both halves, right?**

That is not the usual case. In real-world projects, a developer typically implements either a Model Context Protocol (MCP) client or an MCP server, not both. Someone exposing a service to other developers writes a server, and someone connecting to existing servers writes a client. The CLI chatbot in Claude Academy's course "Building with the Claude API" includes both purely for educational purposes, so that you can see how the two communicate and work together. Treat the pairing as a teaching setup, and expect your own project to typically need just one side.